**Refresh token rotation in Zoom OAuth**

Refresh token rotation is Zoom's practice of issuing a new refresh token on every refresh. A refresh token is the credential an app uses to get new access tokens without asking the user again. Once a refresh succeeds, the token that was sent becomes invalid and must not be reused. The replacement's lifetime varies, with about 90 days being common. The token-lifecycle guide in the partner-built Zoom plugin (anthropics/knowledge-work-plugins) marks this behavior as critical: "Zoom rotates refresh tokens on every refresh."